**Q: Alpine. Claude Code via apk. Steps?**

Download the signing key, add the repository, and install the package along with `bash`. These commands set up the `stable` channel, which is typically about one week old and skips releases with major regressions:

```sh
wget -O /etc/apk/keys/claude-code.rsa.pub \
  https://downloads.claude.ai/keys/claude-code.rsa.pub
echo "https://downloads.claude.ai/claude-code/apk/stable" >> /etc/apk/repositories
apk add bash claude-code
```

Verify the key before you trust it:

```sh
sha256sum /etc/apk/keys/claude-code.rsa.pub
```

The hash should be `395759c1f7449ef4cdef305a42e820f3c766d6090d142634ebdb049f113168b6`. Claude Code supports Alpine Linux 3.19 and later. An apk installation doesn't auto-update through Claude Code, so upgrade it with `apk update && apk upgrade claude-code`.